Marcus, an application security engineer, is sketching a bug-hunting pipeline in Python and isn't sure which steps should share a conversation and which should stand alone. He also needs output that his scripts can parse. The Claude Cookbook vulnerability detection pipeline (April 2026, model `claude-opus-4-7`) uses both styles that the Claude Agent SDK offers. The threat model runs as a multi-turn `ClaudeSDKClient` session: Claude drafts the model from the code, the application owner answers its open questions, and Claude writes the refined result to `THREAT_MODEL.md`. The later stages, find, triage and report, are chained as separate `query()` calls that emit schema-conformant JSON. Marcus can follow the same split, with one session for the back-and-forth stage and separate calls for the rest. A real target requires authorization to assess its code.